**Q: I'm new to this. Our plugin marketplace lives in a private repo that I reach over HTTPS. What does Claude Code need so it can clone it?**

Your git credential helper, where git gets stored credentials, must hold a token for the host, because Claude Code turns off git's prompts and askpass programs during the clone. For GitHub, run:

```shell
gh auth login
gh auth setup-git
```

For any other host, store a personal access token in your git credential helper.

To test it, unset `GIT_ASKPASS` in your terminal and run:

```shell
git -c core.askPass= ls-remote <url>
```

When that command succeeds without prompting you, run the marketplace add or update in Claude Code again.